Backtesting and trading strategy construction are the uses that one Claude marketplace listing names as ideal for its window-based analytics and technical indicators. Those analytics compute volatility, correlation and performance metrics on either a fixed or a rolling window, and the plugin's tools include `ANALYTICS_FIXED_WINDOW` and `ANALYTICS_SLIDING_WINDOW`. The listing belongs to the Alpha Vantage MCP Server.